**Q: Our Bedrock block for the Anthropic Terraform provider has `workspace_id = "default"`. I believe I can delete that line with no effect. Am I right?**

A: Yes. When `platform` is `bedrock`, `workspace_id` holds the Amazon Bedrock project ID instead of a `wrkspc_...` workspace ID. Its value is either `default` or a `proj_...` ID, and `default` is what the provider uses when the argument is unset. Adding or removing `workspace_id = "default"` therefore changes nothing. Whichever value you use, the provider doesn't check that the project exists. A block that names a project looks like this:

```terraform
provider "anthropic" {
  platform       = "bedrock"
  aws_region     = "us-east-1"
  aws_account_id = "123456789012"
  workspace_id   = "proj_example"
}
```